A graduate student in linguistics has set up her API keys and launches a talking assistant on her laptop, but it stops with `ImportError: PortAudio library not found`. She is using the ElevenLabs voice assistant cookbook, found in `third_party/ElevenLabs` of the anthropics/claude-cookbooks repository, which pairs ElevenLabs speech-to-text and text-to-speech with Claude's responses.

The cookbook's troubleshooting guide classes this error, along with audio playback failures, as a dependency issue. Its remedy has two stages. She first installs two system dependencies, PortAudio and FFmpeg, following the instructions for her operating system. Once those are in place, she reinstalls the Python dependencies:

```bash
pip install -r requirements.txt
```

The order matters in the cookbook's steps: PortAudio and FFmpeg come first, and the `pip` reinstall follows.